Beatriz builds an MCP server that reports sales figures to her team's Claude Code sessions. To get a graph, she has been stuffing hundreds of data points into the tool's text result, which buries the short answer that people asked for.

Claude Code 2.1.359 (January 5, 2027) added a separate place for that data on MCP text blocks:

```
_meta["anthropic/chart"]
```

A server can send data there for Claude to chart without adding it to the tool's output. Beatriz moves the series into `_meta["anthropic/chart"]` on the text block and keeps the text itself brief.

The same release extended where charts appear. It added charts in the terminal and VS Code on Bedrock and Vertex AI, and it added charts in WSL terminals, which helps her colleagues who work in those setups.